**One tool for subagents or two?**

*My start-subagent tool already comes back right away and results get delivered later. Feels complete to me. Model is Claude Fable 5.1, coding work.*

Two. Add a separate tool that the lead agent, meaning the agent that delegates, can call to wait for a subagent's result. Because the starting tool returns immediately, it no longer makes the lead pause, so waiting needs a tool of its own. The full arrangement for Claude Fable 5.1 is a starting tool that returns at once, results passed back in a later `user` message when ready, and the waiting tool. Expect waiting to be common: Claude Fable 5.1 still often waits, and the time savings come from runs where it continues with other work.